Ravi's Python script generates a chart of warehouse stock levels and saves it as `stock.jpg` on his laptop. He wants Claude to describe the trend, but the image isn't hosted anywhere, so the Claude API would have nowhere to fetch it from.

The image can travel inside the request. A request is JSON, which is text, and base64 is a way to write any file as text. Ravi opens the file with `"rb"`, converts it, and puts the result in the image block's `data` field:

```python
import base64

with open("stock.jpg", "rb") as f:
    image_data = base64.standard_b64encode(f.read()).decode("utf-8")

content = [
    {
        "type": "image",
        "source": {
            "type": "base64",
            "media_type": "image/jpeg",
            "data": image_data,
        },
    },
    {"type": "text", "text": "Describe the trend in this chart."},
]
```

The `media_type` value states the image's format, here JPEG.